**Q: For recordkeeping, I assumed an adviser just saves the final ads. Does the Claude for Financial Advisors checklist agree?**

A: No, its list is longer. The SEC compliance checklist in Anthropic's Claude for Financial Advisors plugin summarizes Rule 204-2, the SEC's books and records rule, as of July 2026. By that summary, an adviser retains a copy of every advertisement, along with communications relating to advice given or to the receipt or disbursement of funds or securities. Supporting material is kept as well: substantiation backup for material claims of fact, the questionnaires or surveys behind ratings, and written agreements with promoters.